Duplicate labeling is something the Accounting Email Listener prevents by remembering which Gmail messages it has already handled. This Python script, found in the email-agent demo of the anthropics/claude-agent-sdk-demos repository, writes the ID of each processed email to a file on disk. Anyone troubleshooting a tracking issue should inspect that same record, which is named `processed_emails.json`.